An application that passes `stop_sequences=["END", "STOP"]` to the Claude Messages API may want to act differently for each string. Two fields of the response supply the answer. First, `stop_reason` confirms that a custom sequence ended generation by holding the value `"stop_sequence"`. That value alone doesn't distinguish `END` from `STOP`, so the application then reads a second, separate field, which names the sequence that fired and is also called `stop_sequence`.